**`/config key=value` outside the Settings panel**

`/config key=value` is the form of the Claude Code `/config` command that sets a setting directly, as in `/config theme=dark`. Besides an interactive session, it works in non-interactive mode (`-p`) and from the Claude mobile app via Remote Control. It has an exception: a setting that needs your confirmation in the Settings panel, such as `autoContinueAtUsageLimit`, can't be turned on this way.